Custom Skills for Claude call for care at installation, because a Skill, being a folder of instructions, scripts, and resources, can include executable code. Two precautions apply. Install custom Skills only from trusted sources. When a custom Skill comes from an external source, review its contents before using it so that you understand what it does. Anthropic's built-in Skills are tested and maintained by Anthropic.